After uploading a file with `client.beta.files.upload`, a Python developer still has to attach it to the Claude Managed Agents session that should work with it. The attachment is stated when the session is created: list the file's ID and the path to mount it at, next to the existing agent and environment IDs. That list goes in `resources` on `client.beta.sessions.create`.

```python
inputs = [{"type": "file", "file_id": file.id, "mount_path": "/data.csv"}]

session = client.beta.sessions.create(
    agent=agent.id,
    environment_id=environment.id,
    resources=inputs,
)
```